Daniel, a technical writer, is updating an onboarding guide and has two open questions about his team's Anthropic Workspace. Which geography applies when a request doesn't specify one, and can the place where workspace data is stored be changed later?

Both answers sit in `data_residency`, a nested read-only attribute of the `anthropic_workspace` data source in the Anthropic Terraform provider.

`default_inference_geo` is the inference geo applied when requests omit the parameter. Its available values are "global" and "us".

`workspace_geo` is the geographic region for workspace data storage. Its only available value is "us", and it is immutable after creation, so it cannot be changed on an existing Workspace.

Daniel's guide should keep the two apart: the first is a fallback for inference requests, and the second describes storage.